Preparing a briefing for her board, a startup's head of product wants one concrete figure for how much of an established company's code is written by AI, and how quickly ideas there turn into something people can try.

The introduction to Boris Cherny's Office Hours interview with Spotify's Niklas Gustavsson supplies both. It states that 73% of pull requests at Spotify were AI-authored at the time of the interview. A pull request is a proposed code change submitted for merging. The introduction also says that anyone with an idea could have a working prototype in an hour or two. To cite the number accurately, she should describe it as a share of pull requests, attribute it to the interview's introduction, and present it as Spotify's situation when the conversation took place.